**Meeting minutes: scoping a localization agent on Claude Managed Agents**

*Item 1: which version to target.* Priya noted that last quarter's experiment was written against a preview shape. Claude Managed Agents has a GA (generally available) version, and migration paths lead to it from earlier APIs and from preview shapes. The group agreed to follow the migration path first and to add features only afterwards.

*Item 2: judging a finished translation.* Tomás asked how the team would state what "done" means. Outcome definitions address this, because they come with evaluation hooks and a configuration for success criteria. He will draft criteria for one language as a trial.

*Item 3: one agent or several.* Wen proposed a sub-agent per target language. Multi-agent orchestration in Claude Managed Agents covers composition patterns, the invocation of sub-agents and the handoff of results. Wen will write up how each language's result should be handed off before the group commits.

*Item 4: the style guide.* Priya suggested delivering the house style as a skill. Skills in Claude Managed Agents have a packaging model and a loading model, and she will check the guide against both.

*Item 5: the terminology lookup.* Tools come in two forms, the built-in toolset and custom tool definitions. The terminology database is the team's own service, so the lookup will be a custom tool. Tomás pointed out that tool results have a defined wire format, which the integration must follow.

*Actions.* Priya takes the GA migration and the skill, Tomás takes the outcome and the custom tool, and Wen takes the orchestration proposal.